**Adding an external key config to an organization**

To add an external key config in the Claude API, a caller sends a **POST** request to `/v1/organizations/external_keys`. Ownership of the resulting config goes to the caller's own organization. The method matters here, because a GET on the same path lists configs instead of making one. This POST operation is named Create External Key, one of the six External Keys endpoints.